Picture a Claude API application whose early turns and later turns call for a different balance of cost and quality. The platform has a parameter with levels for that balance, and two methods exist for switching levels while the conversation continues. The parameter is effort. Because effort interacts with thinking, an application that uses thinking should review that relationship too; `https://platform.claude.com/docs/en/build-with-claude/effort.md` covers it alongside the tradeoffs and the two methods.